Seven settings sit in one object in a laundry-pickup startup's code-review script, and the developer must sort them between two calls.

Claude Managed Agents separates the agent, which is persistent and versioned, from the session that references it. In the TypeScript SDK, `model`, `system` and `tools` go to the agent. The environment, `async_tools`, `title` and `resources` go to the session.

```typescript
const agent = await client.beta.agents.create({
  name: "Code Reviewer",
  model: "claude-opus-5-6",
  system: "You are a senior code reviewer.",
  tools, // toolset and custom tools
});

const session = await client.beta.sessions.create({
  agent: { type: "agent", id: agent.id, version: agent.version },
  environment_id: environment.id,
  async_tools: { type: "enabled" },
  title: "Code review session",
  resources, // such as a GitHub repository
});
```

The agent is created once during setup, never in the request path, and its ID is stored. A session can override `model`, `system` or `tools` for itself alone with the `agent_with_overrides` form of `agent`.